**Q: Layout of the cost basis results table in tres-cost-basis?**

For assets that have cost basis data (their `costBasis` field is not null), the tres-cost-basis skill in the TRES Finance plugin for Claude Code instructs Claude to build a table with five columns: Asset, Wallet, Holdings, Cost Basis ($) and Realized P&L ($). Rows are ordered by absolute realized P&L, descending, so a large realized loss ranks above a smaller realized gain. Gains are marked in green with a +, and losses are marked in red with a -. Assets that have a balance but no cost basis data appear in a separate list rather than in this table.